A user who has only a name, an email address or a LinkedIn URL for someone can ask Claude for a full contact card covering email, phone, title, location and company details. According to the marketplace listing that describes this feature, the card comes back in seconds, including for fuzzy lookups in which no exact match is available. The feature is the contact enrichment skill of the Apollo plugin, which links Claude Code and Cowork to Apollo.io.